Finishing the install behind a TLS-inspecting corporate proxy covers only the download; Claude Code's API requests also need to trust the corporate CA bundle. One environment variable, pointed at that PEM file, handles this once Claude Code is installed. A Windows PowerShell user sets it like this:

```powershell
$env:NODE_EXTRA_CA_CERTS = 'C:\path\to\corporate-ca.pem'
```

The macOS and Linux form of `NODE_EXTRA_CA_CERTS` uses `export`:

```bash
export NODE_EXTRA_CA_CERTS=/path/to/corporate-ca.pem
```